A grant-writing assistant shows users the size of a request before sending it. When a long draft pauses, the developer estimates the continuation's size by counting characters, afraid that a proper check would use up the one value that lets the draft continue.

Claude's token counting endpoint handles this directly. With Resumable Messages (beta, header `resumption-2026-10-08`), it accepts the `resumption` parameter:

```json
{
  "resumption": { "type": "enabled", "token": "Er0BCkYIBxgC..." }
}
```

The returned count includes the incomplete block, meaning the part Claude was still writing at the pause. Counting doesn't consume the resumption token, so the app can count first and then send the same token to resume the turn. The SDK's automatic resuming doesn't apply to token counting.